**Worked example: listing models and checking a context window in PHP**

A developer using the Claude API PHP SDK wants a script that prints every available model ID and then reports the context window of one model.

The first attempt loops directly over `$client->models->list()` and does not get models. A list call returns a page, and `foreach` applied to a page produces pages rather than the items inside them. Two methods give access to items: `pagingEachItem()` fetches all of them, and `getItems()` returns only those on the current page. The script needs the full list, so it uses the first.

For the second job there is no need to list anything. `$client->models->retrieve($id)` fetches a single model, and its `maxInputTokens` property holds the context window.

The script should also give up on a slow connection. Since the SDK does not enforce its own `'timeout'` option, the limit goes on a Guzzle client passed as `'transporter'`. That option and `'maxRetries'` both sit inside `requestOptions:`, as the constructor has no `timeout:` or `maxRetries:` argument.

```php
use Anthropic\Client;
use GuzzleHttp\Client as GuzzleClient;

$client = new Client(requestOptions: [
    'transporter' => new GuzzleClient(['timeout' => 5.0]),  // seconds
    'maxRetries' => 2,  // the default
]);

foreach ($client->models->list()->pagingEachItem() as $model) {
    echo $model->id, "\n";
}

$id = 'claude-opus-5-6';
$model = $client->models->retrieve($id);
echo $model->maxInputTokens, "\n";
```

Had the goal been a quick look at the first page only, `$client->models->list()->getItems()` would have been the call to loop over.